**If we go Cowork-only for Claude Science, can I still use it on my phone and run code on my workstation's GPU?**

No to both. In a Cowork-only setup, Claude Science (beta) lives in the Claude desktop app on Mac or Windows. Code runs either on your computer, without using its GPU, or on a server or cluster that you reach over SSH. The recommended setup, **Chat and Cowork unified**, is broader: you can use Claude Science on web, desktop, and mobile, and code can run in the cloud, on your computer, or on a server or cluster. Cowork-only is the option for Team and Enterprise organizations that keep the unified setting off.